Priya maintains three automated jobs that review code for her team while her laptop is closed. She lives in the terminal and dislikes opening a browser just to check what she set up or to kick one off early before a release.

Her jobs are Claude Code cloud scheduled tasks, formerly called routines: saved combinations of a prompt, repositories and connectors that run in the cloud. The feature is in research preview and available on Pro, Max, Ultra, Team and Enterprise plans. The Claude Code CLI manages these tasks through three `/schedule` subcommands:

```
/schedule list
/schedule update
/schedule run
```

`/schedule list` shows her scheduled tasks. `/schedule update` changes one of them. `/schedule run` starts one immediately. Before the release, Priya runs `/schedule list` to see what exists and then `/schedule run` to start the review now.